Priya manages a four-person software team that has just been told to start building with Claude. One engineer wants help inside the codebase, another wants to call the model from the company's own application, and a third is curious about software that carries out tasks with less supervision. She would rather send everyone one link than assemble three reading lists.

Claude Academy, at academy.claude.com, has a collection called "Build with Claude" that spans all three interests. Its stated scope is Claude Code, the Claude API, and agents. Priya can share https://academy.claude.com/collections/build-with-claude and let each engineer pick the relevant part. The topics include Claude Code's core workflows, a first API call, subagents that work in parallel, writing skills, building an MCP server, and running a small eval on one's own data.